Point-of-sale software for bicycle shops, written in C#, uses Claude to draft repair estimates. Different deployments configure their credentials in different ways, and the team updating `Anthropic` to 13.0.0 (API version `2026-10-21`) needs a list of which settings now produce a different header.

These settings switch from `X-Api-Key` to `Authorization: Bearer <key>`, the header `AuthToken` already uses:

- `ApiKey` on `AnthropicClient` and on `ClientOptions`
- the `ANTHROPIC_API_KEY` environment variable
- `ApiKey` in `AwsClientOptions` and `ANTHROPIC_AWS_API_KEY`, in the `Anthropic.Aws` release that depends on v13

Two settings are unaffected. `AnthropicFoundryApiKeyCredentials` still sends its key as `x-api-key`, and `ApiKey` in `MantleAwsClientOptions` was already a bearer token.

Version 1.0.0 of `Anthropic.Aws` needs version 13.0.0 of `Anthropic`, so deployments that use it should move both packages in the same upgrade. Any gateway or in-program code reading `X-Api-Key` for the switched settings needs updating as well.